A summer intern builds a table of eight past acquisitions by pasting valuation ratios from an older deck. The average at the bottom was pasted too, from a version that listed only six deals.

The content mapping reference in the pitch-deck skill of the Pitch Agent plugin (`slide-templates.md`, in Anthropic's anthropics/financial-services GitHub repository) addresses both shortcuts on transaction comparables slides. Multiples such as EV/Revenue and EV/EBITDA "should be calculated from transaction data, not just copied." The calculation is EV ÷ Metric, meaning enterprise value divided by the revenue or EBITDA figure.

Summary statistics, which are the mean, median, high and low of the multiples, require calculation across all transactions. The verification questions ask whether multiples are calculated correctly and whether the statistics cover every transaction in the table. The intern recomputes each multiple from the deal data, then recalculates the four statistics over all eight rows.